`CLAUDE_CODE_ENABLE_AWAY_SUMMARY` overrides whether session recaps are available in Claude Code. A value of `0` forces recaps off whatever the `/config` toggle says. A value of `1` forces them on when the `awaySummaryEnabled` setting is `false`. In both directions, the variable takes precedence over that setting and over the toggle in `/config`.

```bash
export CLAUDE_CODE_ENABLE_AWAY_SUMMARY=0
claude
```